A collections clerk at a catering business sees nothing older than ninety days on a shortened list of debtors and wonders whether an old unpaid bill could still be hiding.

It could. Anthropic's Small Business plugin reports a measurement in its QuickBooks report traps file, taken on the same ledger on the same day:

| Call | `summary.totalReceivables` | Customers | 91+ bucket |
|---|---|---|---|
| `top_n = 10` | USD 25,907.38 | 10 | USD 0 |
| no `top_n` | USD 37,054.65 | 20 | USD 467.00 |

The aging call limited to ten customers understated receivables by 30% and showed the 91+ day bucket as empty. The one genuinely bad debt on the book disappeared silently, because the summary of a constrained call covers only the returned rows and gives no sign of truncation. The file tells skills to get the total from the balance-sheet A/R line instead.